Red squiggles appeared in a fitness coaching app's C# project the moment its developer reused one variable in two places. The variable holds the tool definitions for logging workouts. It works when asking Claude for a reply, yet a type mismatch shows up when it is handed to the call that measures request size.

The cause is a type difference in the Claude C# SDK. Token counting goes through `client.Messages.CountTokens` with `MessageCountTokensParams`, and its `Tools` property uses the union type `MessageCountTokensTool`. Creating a message goes through `client.Messages.Create` with `MessageCreateParams`, whose `Tools` property uses another union type, `ToolUnion`.

So a collection typed for `ToolUnion` belongs to message creation, and the counting call needs its tools typed as `MessageCountTokensTool`. The developer does not have to hunt for these spots by hand: when tools are passed to token counting, the compiler flags the difference where it matters.